The DataGrail plugin for Claude lists 24 tools on its Claude marketplace page. Judging by their names, they cover integrations, cookies and consent, privacy requests and tickets, assessments, inventory and risks. Examples include `fetch_my_integrations`, `fetch_cookies`, `get_consent_updates`, `search_tickets`, `search_assessments`, `search_inventory` and `search_risks`. DataGrail's stated purpose is to automate privacy operations tasks using agentic workflows within Claude.